**Pinning where an agent's inference runs on a self-hosted server**

Fixing the region for an agent's model inference is possible in self-hosted Claude Managed Agents when the Claude API answers the server's model calls, that is, with the `anthropic` inference provider. The agent field for this is `inference_geo`. Java and PHP code spells it `inferenceGeo`, while C# and Go code spells it `InferenceGeo`. Leave it out of requests on every other provider, because the server will refuse a request containing it.